**Q: I assumed `${CLAUDE_PLUGIN_ROOT}` only works in shell lines for launching scripts. True?**

Not true. The plugin-dev command-development skill shows `${CLAUDE_PLUGIN_ROOT}`, the variable holding a Claude Code plugin's absolute path, in two roles. With inline bash execution (`!` plus a backticked command) it runs scripts:

```markdown
---
description: Analyze using plugin script
allowed-tools: Bash(node:*)
---

Run analysis: !`node ${CLAUDE_PLUGIN_ROOT}/scripts/analyze.js $1`

Review results and report findings.
```

A shell script is run the same way:

```markdown
!`bash ${CLAUDE_PLUGIN_ROOT}/scripts/script.sh`
```

Combined with the `@` file-reference syntax, it includes plugin files in the command, such as configuration or a template:

```markdown
@${CLAUDE_PLUGIN_ROOT}/config/settings.json

@${CLAUDE_PLUGIN_ROOT}/templates/report.md
```